**What event do I post to say yes or no to a held tool call, and which ID goes in it? Managed Agents, Java SDK.**

Send a tool confirmation event, built with `BetaManagedAgentsUserToolConfirmationEventParams`. Its `toolUseId` is the `id()` of the tool-use event that paused, and its `result` is `Result.ALLOW` or `Result.DENY`. The session ID goes in the `send` call:

```java
import com.anthropic.models.beta.sessions.events.BetaManagedAgentsUserToolConfirmationEventParams;
import com.anthropic.models.beta.sessions.events.EventSendParams;

var call = event.asAgentToolUse(); // the paused call from the stream

client.beta().sessions().events().send(session.id(), EventSendParams.builder()
    .addEvent(BetaManagedAgentsUserToolConfirmationEventParams.builder()
        .toolUseId(call.id())
        .result(BetaManagedAgentsUserToolConfirmationEventParams.Result.ALLOW)
        .build())
    .build());
```

To refuse the call, pass `BetaManagedAgentsUserToolConfirmationEventParams.Result.DENY` in the same place. The `send` method is the same one that carries user messages in the Anthropic Java SDK; only the event inside `addEvent` differs.